Before committing cluster time, a computational biologist wants a quick look at a study in NCBI GEO. She needs to know what it is about, what species it used and how large the raw data is.

The `info` subcommand of `scripts/sra_geo_fetch.py`, included in the nextflow-development skill of Anthropic's bio-research plugin, gets metadata about a GEO study before downloading. Its general form is `python scripts/sra_geo_fetch.py info <GEO_ID>`, and for study GSE110004 it looks like this:

```bash
python scripts/sra_geo_fetch.py info GSE110004
```

The output includes the study title and summary, the organism with an auto-suggested genome, and the number of samples and runs. It also reports the data types present (RNA-Seq, ATAC-seq, etc.), the estimated download size and a suggested nf-core pipeline. This is the first step of the skill's GEO/SRA data acquisition guide, so she can judge the study from its metadata before reviewing sample groups or fetching files.